**Q: I've got a board meeting Wednesday and the background is scattered across emails and shared files. I really don't want to hunt through each system. Can Claude pull it together?**

Yes. Through the Microsoft 365 connector, Claude can search your email threads, SharePoint documents and OneDrive files for relevant background and turn it into meeting prep material. Name the meeting, what to look for, and the shape you want. One approach is to have it search for budget discussions, Q3 performance data and board questions sent ahead, then write a one-page brief with four parts: decisions the board expects, questions raised in advance, key numbers needed, and topics requiring more input.